**What Claude Code's AWS credential cache covers**

The AWS credential cache in Claude Code on Amazon Bedrock stores, in memory, the credentials resolved from the AWS default provider chain. It applies to four methods: a profile saved with `aws configure`, access key environment variables, an SSO profile, and AWS Management Console credentials obtained with `aws login`. The exception is an Amazon Bedrock API key, which isn't cached this way because it doesn't use the provider chain.